**What flips a Claude CMEK key from "Not attached" to "In use", and how do I flip it back?**

Attaching does it, and you can't flip it back. A customer-managed encryption key (CMEK) begins in the Not attached state. Once you attach it to a workspace on Claude Platform, or add it to the organization on Claude Enterprise, it moves to In use, the state in which Claude reads and writes your data. An attached key can't be removed or replaced, so no action returns it to Not attached. From In use, the key can move to Unavailable (you disable it or remove Anthropic's access) or to Deleted (you delete it in your key management service).